Oluwaseun runs a support bot for a bicycle retailer. He wrote a function that should run before every customer message reaches the model, exposed it as a tool, and cannot count on it being called each time.

He picked the wrong mechanism. In the Claude Agent SDK for Python, a tool is something the model chooses to call; it sits in the tool list and runs whenever the model decides. A hook is a Python callback that fires automatically on SDK lifecycle events, and the model doesn't know it exists.

His function belongs in a hook on `UserPromptSubmit`, the event that fires every time a user message is about to be sent. Other fixed events include `PreToolUse`, `PostToolUse` and `Stop`. Tools suit capabilities the agent needs, while hooks suit guardrails, context injection, audit logging and blocking dangerous operations.